**Q: I asked Claude in Slack to stop replying unprompted in our channel, and it declined. Is asking in Slack the only way to change this?**

No. Claude Tag's **How Claude participates** setting can also be changed on the channel's Configure page, which you open from the **Configure** link in the footer of any Claude reply in the channel. An Owner or a Claude Tag admin can change it in Claude Tag admin settings at https://claude.ai/admin-settings/claude-tag.

Claude declines when an Owner or a Claude Tag admin has locked the channel's settings by setting **Channel member edits** to **Block**. That lock also stops channel members on the Configure page, though a channel manager assigned to the channel can still change the setting there. Ask an Owner or a Claude Tag admin to make the change in admin settings.